**Timeline of an earnings update, from release to handoff**

The earnings-analysis skill in Anthropic's anthropics/financial-services repository ties an earnings update, its report on a company's quarterly results, to several points in time.

**Choosing the quarter.** Claude is told to search actively for recent earnings and verify that all data belongs to the latest quarter. Relying on its knowledge cutoff, where its training knowledge stops, is ruled out. The release date should fall within the last 1-3 months; one that is 6+ months old fails the check, as does any outdated information.

**24-48 hours after the release.** This is the window in which the report should be published.

**Beyond 48 hours.** A report this late is to be acknowledged as a "delayed reaction".

**At handoff.** The user receives a summary headed "[Company] Q[X] [Year] Earnings Update Complete". It labels the quarter BEAT, INLINE or MISS and gives the variances in revenue and EPS (earnings per share). After three key takeaways come the updated fiscal-year revenue and EPS estimates, each with its prior value and percentage change. The rating is marked MAINTAINED, RAISED or LOWERED, and the price target is shown with its prior level and percentage upside.

**What is handed over.** The summary closes by listing a DOCX report of 8-12 pages, 8-12 embedded charts, updated estimates comparing old with new, and a complete sources section with clickable hyperlinks. An updated XLS financial model may be added but is optional. The file is named on the pattern `[Company]_Q[X]_[Year]_Earnings_Update.docx`.